A museum's web developer is testing an online sketch pad through the browser toolset of the Claude Messages API. He needs to draw a bent line: press the button, travel through several points, and let go only at the end.

Three actions combine for this. `left_mouse_down` presses and holds the left mouse button at a viewport coordinate, meaning a point measured in pixels from the left and top edges of the visible browser area. `mouse_move` moves the pointer to a viewport coordinate without clicking. `left_mouse_up` releases the left mouse button at a viewport coordinate, and pairing it with `left_mouse_down` performs a custom drag.

His sequence is therefore one `left_mouse_down` at the starting point, a `mouse_move` for each bend, and a `left_mouse_up` at the final point. Each arrives as a `tool_use` block with `toolset_name: "browser"`.